**Q: Which sessions did Anthropic's own staff lead at Code with Claude: Extended San Francisco?**

The agenda for May 7, 2026 included a community general session led by Boris Cherny, Anthropic's Head of Claude Code, from 9:30 to 9:45 AM Pacific Time. Anthropic-led workshops on the agenda included "How we Claude Code" with Thariq Shihipar from 10:00 to 10:45 AM, "Ship your first Managed Agent" with Gagan Bhat from 11:00 to 11:45 AM, and "Agents that remember" with Tina Vachovsky from 12:00 to 12:45 PM.